**The `subagents` key, field by field**

`subagents` is the key inside a `multiagent_20261001` block that controls which agents a lead can spawn as subagent threads in Claude Managed Agents (beta). `"type": "enabled"` switches it on. `predefined_agents` lists the choices, here a previously created worker by its ID and `{"type": "self"}` for a copy of the lead. `inline_agents` set to `{"type": "disabled"}` turns inline agents off. The complete Python argument to `client.beta.agents.create`, including the neighboring `workflows` key, is:

```python
multiagent={"type": "multiagent_20261001",
            "subagents": {"type": "enabled",
                          "predefined_agents": [worker.id, {"type": "self"}],
                          "inline_agents": {"type": "disabled"}},
            "workflows": {"type": "enabled", "predefined_agents": [worker.id],
                          "inline_agents": {"type": "disabled"}}}
```